Jonas, a QA lead, has a draft retro from Claude Cowork and two complaints. It doesn't sound like his team's usual write-ups, and he can't tell which statements deserve checking first, so he is rereading every line with equal suspicion.

Two practices produce a better draft. For the tone and layout, he drops an example he likes into the working folder, such as a past retro that went over well, and Claude matches its structure and voice. For the review, he adds this phrase to his prompt:

```
flag anything you're not confident about
```

With uncertain points flagged, Jonas knows where to look first when he reviews what Claude Cowork wrote.